**Decision guide: a rubric in the system prompt, or an Outcome?**

Suppose an agent in Claude Managed Agents (beta) writes a cited research brief, and you have criteria for judging it. There are two places to put those criteria.

*In the writer agent's system prompt.* This is allowed, and it helps the writer aim better. The limit is that the writer remains the judge of its own work. It reports success whenever it believes it succeeded, it does not return to refetch a URL it has already cited, and it does not notice when the quote it remembers has drifted from the text on the page.

*In an Outcome.* A `user.define_outcome` event hands the rubric to a separate grader. That grader starts in a fresh context window with only the rubric and the artifact, and the platform holds the loop until every criterion has a verdict. No single prompt, however well written, gives you that separation.

Choose an Outcome when the checks require returning to evidence. The Claude Cookbook research-brief example, whose writer defaults to `claude-sonnet-5-5`, shows such checks:

- The grader calls `web_fetch` on each cited URL. A source is LIVE only when the readable page comes back directly. A 404, a parked domain, a login wall, a paywall, a bot block or 403, or a page that renders only through JavaScript makes it DEAD, and mirrors, reposts and search snippets cannot rescue it.
- Each quote is tested for presence (QUOTE_MATCH or NOT_FOUND, with curly and straight quotation marks treated as the same) and separately for relevance (SUPPORTS_CLAIM or UNSUPPORTED, the latter for a passage that is tangential, contradicts the claim or is just a general statement of fact).